**Drawing boxes around faces in Zoom web video**

Face detection overlays in the Zoom Video SDK for Web need two parts: something to find faces and somewhere to draw on each frame. The finding is done by `faceapi.detectAllFaces(input)` from face-api.js, and each detection carries a `box` that is passed to `ctx.strokeRect`. The drawing happens in an async `processFrame(input, output)` that returns `true`, inside a `VideoProcessor` subclass. The partner-built Zoom plugin in anthropics/knowledge-work-plugins names its example subclass `FaceDetectionProcessor`.

```javascript
async processFrame(input, output) {
  const ctx = output.getContext('2d');
  ctx.drawImage(input, 0, 0);
  const detections = await faceapi.detectAllFaces(input);
  detections.forEach(detection => {
    const box = detection.box;
    ctx.strokeRect(box.x, box.y, box.width, box.height);
  });
  return true;
}
```